A conclusion that says only "We've demonstrated how the Claude Code SDK enables you to build sophisticated multi-agent systems" does less to help readers apply what they learned to their own context. A stronger ending recaps what the notebook covered, ties it back to the learning objectives, and points to further readings, links or ideas, including next steps for real projects. That comparison is drawn in the style guide of the cookbook-audit skill in the anthropics/claude-cookbooks repository.